**Where to look when reviewing Claude Tag**

A new IT lead at a logistics firm has inherited a Claude Tag setup and keeps a spreadsheet of whatever coworkers remember Claude doing. Claude Tag leaves real trails that replace the guesswork, in five places:

1. The **Activity** page in admin settings, with tabs for scheduled work, memory and network events. It opens for Owners of the Claude organization.
2. Memory files, holding what Claude has saved, for each workspace and for each channel that has memory of its own.
3. The attribution on each action Claude takes in a connected tool.
4. The audit log of each connected service, where Claude's actions appear under the service account the organization provisioned.
5. Session transcripts, read through the Compliance API on the Enterprise plan.

Apart from the Activity page, these trails are visible to anyone with access to the underlying surface.